Revenue & Segment Breakdown is the part of the S&P Global tear-sheet skill's Equity Research Tear Sheet that shows revenue by business segment. Its data comes from Query 2b, which asks for 2 fiscal years because two years are needed to compute year-over-year (YoY) growth:

```
"[Company] revenue by segment business unit last 2 fiscal years"
```

If segment data is unavailable, the skill tells Claude to skip this breakdown entirely and not to leave a blank table.